**`--index` and the parent hill-climb directory**

`--index` is a flag of the full viewer, `build-report.mjs`, in the claude-api skill's `/claude-api hillclimb` eval workflow. It is given the parent directory that holds the flows, not a single flow:

```
build-report.mjs --index .claude/hillclimb/
```

The output is an `index.html` containing a link to the report of every child flow. The flag is intended for the case where several flows run in parallel.